**`onNext` and `onComplete` during async auto-pagination in Java**

`onNext(MessageBatch batch)` and `onComplete(Optional<Throwable> error)` are the methods to override in an `AsyncStreamResponse.Handler<>`, which the Anthropic Java SDK accepts in `subscribe`. The first handles each Claude API message batch, and the second handles the end of the stream, with the error present if something failed. Chaining `.onCompleteFuture().whenComplete(...)` after `subscribe` is the futures-based alternative.

```java
CompletableFuture<BatchListPageAsync> pageFuture = client.async().messages().batches().list();

pageFuture.thenAccept(page -> page.autoPager().subscribe(new AsyncStreamResponse.Handler<>() {
    @Override
    public void onNext(MessageBatch batch) {
        System.out.println(batch);
    }

    @Override
    public void onComplete(Optional<Throwable> error) {
        if (error.isPresent()) {
            throw new RuntimeException(error.get());
        } else {
            System.out.println("No more!");
        }
    }
}));
```